**Questions and answers: the 30%+ figure for Cursor's cloud agents**

*Where does the figure come from?*
It appears in the description of a session at Code with Claude San Francisco called "Giving coding agents their own computers: how Cursor built cloud agents." The description says that Cursor's cloud agents are "now behind 30%+ of Cursor's internal merged PRs."

*Who presented that session?*
The presenter was Alexi Robbins, who is listed as Head of Engineering for Cursor's async agents. Robbins covered how the company provided every agent with its own isolated virtual machine (VM).

*What is being counted?*
The count is of PRs, short for pull requests, which are proposed changes to code. Two qualifiers narrow it. The PRs are merged ones, and they are internal to Cursor. The word "now" ties the share to the time when the description was written, and the plus sign marks 30% as a lower bound.

*What do the agents do to produce those PRs?*
Each cloud agent has an isolated VM, and Cursor set things up this way so that an agent can write code, start browsers, and run tests on its own changes. The intended output is a merge-ready PR, and the agents deliver such PRs in parallel.

*What does "their own computers" in the title refer to?*
The phrase refers to those VMs. Cursor's design is one isolated VM per agent, and the agents running under that design are the ones credited with the 30%+ share.